Prior unrepaired damage is deducted exactly once in the desk_agent eval's made-up Acme Insurance manual: half of its estimated cost comes off while the vehicle's value is being calculated, and taking it off again later is forbidden. That value begins as the market valuation, increased by no more than $1,000 for unscheduled aftermarket equipment backed by receipts. The resulting figure is called ACV and is defined in step 9.5, the total loss test, in Anthropic's claude-cookbooks repository.